The Omega Point connector for Claude links Claude to Omega Point, an investment intelligence platform, so that Claude can reason directly over a user's portfolio. It does this by running the same risk and performance analytics that power Omega Point's institutional dashboards. According to Omega Point, the results are grounded in the user's live positions and in today's market "rather than the model's best guess."